**`sandbox.filesystem.allowWrite` in Claude Code 2.1.326**

`sandbox.filesystem.allowWrite` is a setting in Claude Code, Anthropic's agentic coding tool for the terminal, that can give sandboxed commands write access to certain folders. Version 2.1.326 stopped sandboxed commands on macOS, Linux and WSL from writing to some sensitive home folders by default. Some of those folders, though not necessarily all, can be allowed again through this setting. It goes in user settings or managed settings.